Marcus has started a script for producing sample inputs for his translation prompt. So far it is a pile of string replacements, and he is listing the pieces still missing: finding placeholders, formatting samples, calling the model and improving weak results.

The Claude Cookbook notebook "Generate synthetic test data for your prompt template" (August 16, 2024) already includes Python functions for four jobs: extracting variables from templates, constructing example blocks, generating test cases, and iteratively refining the results. A variable is a placeholder in double curly braces, such as `{{thing1}}`, and an example block is an XML-formatted set of sample values.

Among the helpers, `extract_variables` pulls the variable names out of a template, and `construct_example_block` formats a dictionary of values as an example. The notebook works through the Claude API with the model set to `claude-sonnet-5-5`.